During an outage, on-call lead Dmitri edits the monitoring credential Claude uses so that it permits one more API path. The incident thread in Slack has been running for two hours, and he wonders whether the team must start a fresh thread for Claude to pick up the change. A request made five seconds after saving still failed.

No new thread is needed. In Claude Tag, which lets Claude act in team tools from Slack channels, credentials are injected at the network boundary by Agent Proxy, outside the sandbox. Agent Proxy starts applying an edit to a credential or a domain entry within about a minute after it's saved, and this holds for existing threads as well as new ones. Dmitri can wait roughly a minute and ask Claude to retry in the same incident thread.